Counting how many answers Claude gave in each session is the job of one line in a C# help desk for a ski resort. The line compares a message's speaker with an enum value, and since the move to version 13 of the `Anthropic` package, that enum can't be found.

Version 13 of the Claude C# SDK, the first to use API version `2026-10-21`, removed the `Role` enums from two namespaces: `Anthropic.Models.Messages` and `Anthropic.Models.Beta.Messages`. A message can still be asked for its `Role`, but the property now holds a `MessageParamRole`, or a `BetaMessageParamRole` on a `BetaMessageParam`. Only the right-hand side of the comparison changes:

```csharp
// Before
if (message.Role.Value() == Role.Assistant) { }

// After
if (message.Role.Value() == MessageParamRole.Assistant) { }
```

Lines that used the old enum to build a message are fixed differently: name the role's class, such as `UserMessageParam`, and delete `Role`.